**Q: Our on-call automation pauses agents with the server API key. Will each agent's creator be able to unpause afterward? Self-hosted Claude Managed Agents, built-in roles.**

Only if that creator is also an administrator. The server treats its API key as an administrator, so a pause sent with the key is an administrator's pause. Under the built-in roles, nobody but an administrator can lift such a pause.

Order doesn't change the outcome. Suppose a creator without administrator rights pauses the agent first, and your automation then pauses it again with the key. The pause now belongs to the administrator, and the creator can no longer lift it. Plan for an administrator to handle the unpause in either case.